Whether a failed Claude API request is sent again from Ruby normally depends on the kind of failure. The Anthropic Ruby SDK tries again after a timeout, a connection error, a 5xx server error, or a status of 408 Request Timeout, 409 Conflict or 429 Too Many Requests, stopping by default after the third attempt (two retries). A response can override the status-based decision in either direction by carrying `true` or `false` in the header `x-should-retry`.